A developer building a research tool sees that her extracted graph is tidy but thin. Several links that are plainly stated in the documents never show up, and she wants to know whether changing the instructions would bring them in.

The knowledge graph evaluation README in Anthropic's claude-cookbooks repository calls recall on relations "the hard number". In its baseline, recorded with `claude-haiku-4-5` and the guide's extraction prompt, relation recall was 0.55–0.70, an indicative range. The README's explanation is that the extractor tends to be conservative, preferring fewer high-confidence edges, meaning links between entities, over exhaustive coverage.

She can tune the extraction prompt for higher recall, for example with the instruction "extract every stated relationship, even minor ones". The README warns that this trades precision for recall: more of the true links are found, while a smaller share of the extracted links are correct.